A managed-token mint event is the provisioning of a managed credential for a user's use of a connector. In Get Connector Usage (`GET /v1/organizations/analytics/connectors`), a beta Claude API endpoint for Claude Enterprise organizations with a `read:analytics` key, such events carry user attribution but no surface attribution. They therefore count as observed auth activity on `user_id` and `rbac_group_id` cuts, credited to the user the credential was provisioned for. They never count on a cut that references `product`, whether through `group_by[]` or `filter[]`.